Jonas, a backend developer, has twice seen his work described wrongly in the status that the project lead sends to stakeholders. He only saw the text after it had been forwarded, when it was too late to fix.

A Claude Tag weekly status routine puts a review step in front of the whole team. With Claude Tag in the team's channel and the tracker connected, the routine has Claude gather the week's information on a schedule and post the digest as a draft in that channel. Anyone on the team can reply to the draft to correct it, and the project lead forwards it on afterwards. So when Jonas reads that his migration is finished while one step remains, he replies under the post, and the lead sees the correction before sending anything on.